**`resized_size()` in the zoom-tool pattern**

`resized_size()` is a reference implementation from Anthropic's public docs that the Claude Cookbook zoom-tool recipe uses to pre-resize an image before sending it to Claude. After pre-resizing, the pixel coordinates Claude emits map 1:1 onto the image the developer holds. Two companion steps complete the convention: the prompt states the image dimensions and that the origin is the top-left corner, and the zoom tool accepts absolute pixel coordinates, as in this Python signature:

```python
def zoom(x1: int, y1: int, x2: int, y2: int, image_index: int = 0) -> list:
    ...
```